**Our logger saves response bodies but throws away headers. When a Claude API call fails, have we lost the ID that identifies the request?**

No, the ID should be in what you saved. Since August 19, 2025, Claude API error response bodies have included the request ID directly. This was an addition, not a move: the existing `request-id` header is still there alongside it. For a failed call you can read the identifier from either place, the header or the error body. With a logger that keeps only bodies, look in the stored error body for any failure from that date onward.